**Q: I subscribe to two video windows back to back in my Zoom Video SDK Windows app and get a subscribe failure with reason 6. I assume the calls are too close together?**

That's correct. When the `onVideoCanvasSubscribeFail` callback fires with reason 6, named `TooFrequentCall`, subscribe is being called too frequently. The Windows troubleshooting guide in the Zoom plugin for Claude fixes it by putting `Sleep(200)` between successive `subscribeWithView` calls:

```cpp
canvas->subscribeWithView(hwnd1, ...);
Sleep(200);  // Add delay
canvas->subscribeWithView(hwnd2, ...);
```

Here `hwnd1` and `hwnd2` are the two window handles, and the delay sits between the first subscription and the second.